On Monday, a data engineer submitted his query-review workflow for company-wide use in Claude, and he still needs it for daily work while approval is outstanding. He submitted it as a skill with "Publish to org," which sends a skill to the organization's library on Team and Enterprise plans, and his organization requires review.

Waiting doesn't lock him out. He can keep using and editing his own copy, and he can withdraw the submission if he decides it isn't ready.

To see where things stand, he looks at the skill's status. It shows pending, changes requested (with the reviewer's note), or published. Claude also saves him from checking repeatedly, since he gets an email when the skill is approved.